Watching Claude Code usage as it happens, defining custom metrics, or raising alerts calls for a different tool than producing a daily report. For those live monitoring needs, the option to consider is the OpenTelemetry integration in Claude Code. Polling the Admin API's Claude Code usage report would not achieve it, because that endpoint, the Claude Code Analytics API, serves only metrics aggregated per day and has no real-time output.